**Personal environments in Claude Code**

A personal environment is an Anthropic-hosted cloud environment for Claude Code cloud sessions that belongs to one person. Each member's **Default** environment is an example. An organization on a Team or Enterprise plan can turn personal environments off, and doing so requires an Owner role. The feature exists to limit what members can do in cloud sessions: the Owner first configures the limits on shared environments, which are available to every member of the organization, and then disables personal environments.